**Which Zoom IQ APIs can I call with read-only conversation access?**

Two classic OAuth scopes apply: `iq_conversation:read` ("View your conversations information") and `iq_conversation:read:admin` ("View all conversations information"). The Zoom plugin's classic scopes reference in anthropics/knowledge-work-plugins gives both the same five APIs: List conversations, Get conversation information, Get conversation interactions, Get conversation content analysis and List scheduled meetings. The first four are each listed a second time with a [Deprecated] tag, which brings each scope to nine entries. List scheduled meetings appears only once, without a deprecated version.